A developer building a continuous-integration assistant has one tool that takes minutes, and Claude sits idle until it returns. Async tools on the Claude Messages API address this: the application answers the slow call immediately and sends the outcome later. The request must also declare the wait tool, which Claude calls when it has nothing else to do or say until a result arrives. Its entry has only a type and a name, and it sits next to the custom tools:

```json
"tools": [
  {
    "name": "run_tests",
    "description": "Run the test suite of one package. A run takes minutes.",
    "input_schema": { "type": "object", "properties": { "package": { "type": "string" } }, "required": ["package"] }
  },
  { "type": "wait_20261101", "name": "wait" }
]
```

No beta header is needed for async tools. Claude Opus 4.8 and newer models support them; on an older model, a request containing the wait tool returns a 400 error.